To gain access to various large language models (LLMs), including Claude, the customer experience provider Humach had large language model technology from Amazon Bedrock implemented by an outside partner. The work was led by that partner's CTO, Travis Rehl, as the Claude case study on Humach recounts. His firm, an AWS Premier Tier Services partner with a specialty in AI and machine learning services on Amazon Web Services, is Innovative Solutions.